**Keeping Claude Code data somewhere other than `~/.claude`**

Out of the box, Claude Code writes its saved conversations, called session transcripts, into a folder tree beneath `~/.claude`. A different location can be wanted, for example by a host that embeds Claude Code and gives every session a config directory of its own. Relocating the storage, transcripts included, is done with an environment variable named `CLAUDE_CONFIG_DIR`.